**Runlayer: An Overview**

Runlayer is an AI security and enablement platform powered by Claude. It appears in the agents and products section of the Claude Marketplace, and enterprises use it to discover, secure and manage AI clients across the organization.

The company frames its purpose around two pressures. The first falls on security teams. According to Runlayer, employees are running agents and connecting MCPs (Model Context Protocol connections between AI tools and other systems) faster than Security can see them. The second falls on AI leaders, who have to drive adoption and prove return on investment (ROI) without a playbook. Runlayer says its answer is to give every employee the "golden path" to build agents and delegate real work, with security and control built in.

Two features correspond to these pressures. Shadow AI Discovery relates to the visibility problem. It continuously detects unsanctioned AI use, and the detection reaches down to individual MCPs and individual tool calls. Findings come with full user attribution, so the activity is tied to the user behind it.

Runlayer Agents relates to the adoption problem. A user writes a natural language prompt, and the feature builds a governed agent from it. Runlayer also suggests the best model and harness for that agent, the harness being the framework the model runs inside.

Taken together, these features reflect both halves of the label "AI Security and Enablement Platform": one finds AI use that was never approved, and the other offers a governed way to create agents.